To stop a scheduled task from moving to a possibly more expensive model when the organization's default changes, the user selects a specific model inside the task. This matters in Claude Desktop on third-party (3P) because a task can otherwise adopt the new default, the first entry in `inferenceModels`, as early as its next run. There is a nuance in the Claude tab: unless `alwaysStartWithDefaultModel` is `true`, the task tracks the model the user chose, and stays put when the default change doesn't override that choice. The tasks affected are those saved with the **Default model** option.